**Design note: where control sits when users sign in to other apps with Claude**

*Scope:* Claude Team and Enterprise plans. Signing in to other apps with Claude is a beta feature that lets a user enter another app with their Claude account. Three parties are involved, and each one governs a different piece.

**The user holds the link.** When a member signs in to an app with Claude, the resulting link between that app and the Claude account belongs to the member personally. It isn't the organization's.

**The Claude organization governs the Claude login.** An organization that requires single sign-on (SSO), meaning login through its own identity system, keeps that requirement intact. Members still log in to Claude through SSO, because the feature does not bypass it. Owners have no switch for the feature itself, though. They can't disable it, and they can't restrict members to a chosen set of apps.

**The other app governs its own SSO rule.** An organization that wants SSO to be mandatory in the other app sets that requirement in the app's admin settings.

*Consequence for planning:* an access design should not depend on an allowlist of apps or an off switch in Claude, since owners have neither. A company that wants SSO both for Claude and for a scheduling app its staff use has two settings to look after. One is the SSO requirement on its Claude organization, and the other is the SSO requirement configured in the scheduling app's admin settings.